A platform engineer is chasing an odd failure in her team's Claude Code setup. She already collects OpenTelemetry data, but she needs to see exactly what was sent to the API and exactly what came back, and she has been considering wiring up her own logging proxy to capture it.

Claude Code 2.1.111, released April 16, 2026, added an environment variable for this purpose: `OTEL_LOG_RAW_API_BODIES`. It made Claude Code emit full API request and response bodies as OpenTelemetry log events, and it was intended for debugging. By setting the variable in the environment where Claude Code runs, the engineer could read both sides of each exchange as log events. The events carry the full bodies, covering the request that Claude Code sent as well as the response that it received.